FRCP 30 or its state equivalent, the local rules, and a judge's standing orders on depositions are the authorities to research when preparing to depose a witness. Which ones apply depends on the forum and the type of witness, so a single preparation structure is not to be reused for everyone. Anthropic's claude-for-legal litigation-legal plugin builds this research into its `deposition-prep` skill, which requires Claude to support it with citations to primary sources.